**Before I refactor: does sending Claude a system message partway through a chat require a special opt-in or a different Python method?**

Neither. Mid-conversation system messages in the Claude API need no beta header, and the Anthropic Python SDK sends them through the regular `client.messages.create` method. You add a `system`-role entry after the user turn:

```python
response = client.messages.create(
    model=MODEL_ID,  # must support mid-conversation system messages
    max_tokens=16000,
    messages=[
        {"role": "user", "content": user_message},
        {"role": "system", "content": "Terse mode enabled - keep responses under 40 words."},
    ],
)
```

What decides availability is the model. One that lacks the feature returns a 400 with `role 'system' is not supported on this model`. The entry can't be `messages[0]`, and it must be last or be followed by an `assistant` turn.